`GetMeetingRecordingController()` is the method of the meeting service in the Zoom Meeting SDK for Linux that returns the recording controller, and it opens the raw-recording pattern shown in the Zoom plugin's `meeting-sdk/linux` skill. With the controller in hand, the bot calls `CanStartRawRecording()` and compares the result with `SDKERR_SUCCESS`. A match means it may call `StartRawRecording()`. Any other result means the bot still needs host or co-host status, or a recording token.

```cpp
auto* record_ctrl = meeting_service->GetMeetingRecordingController();

SDKError can_record = record_ctrl->CanStartRawRecording();
if (can_record == SDKERR_SUCCESS) {
    record_ctrl->StartRawRecording();
    // NOW you can subscribe to audio/video
} else {
    // Need: host/co-host status OR recording token
}
```